The Code Modernization plugin's live progress pane (early access) has six options: `system`, `track`, `panel`, `xray`, `commandPrefix` and `legacyDir`. They are set in `/config` or under `pluginConfigs` in settings. `xray` is on by default and attaches analysis context to legacy reads. `commandPrefix` defaults to `/code-modernization:modernize-` and sets how the pane writes the plugin's commands. `legacyDir` defaults to `legacy` and names the read-only tree.